**Bare ID string vs. `{type: "agent"}` object on session create in Claude Managed Agents: same thing?**

They both pick a saved agent and leave its configuration untouched, but they choose the version differently. A bare string resolves to the agent's latest version. The object form is a pinned reference: it carries `id` and `version`, and the session uses the version you state.

```
agent="agent_abc123"           # latest version
{type: "agent", id, version}   # pinned to the stated version
```

Pick the string when the session should run the newest configuration, and the object when it should run one known version. Neither form overrides fields. Changing `model`, `system`, `tools`, `mcp_servers` or `skills` for a single session takes a third form, `agent_with_overrides`. Managed Agents is in beta, so the SDK call is under `client.beta.sessions`.